Right after a deploy, a hiking route planner starts failing with 400 errors, but only in conversations that were already open. The release reworded the description of a trail-conditions tool. The planner uses thinking and sends Claude's earlier thinking blocks back with each turn.

That rewording is a plausible cause. On Claude models with preserved thinking, editing the tools, the system prompt or an earlier message risks more than a prompt cache miss: a request that sends thinking blocks back can get a 400 error.

For conversations in progress, keep the tools and top-level system prompt as first sent. On a model that supports mid-conversation system messages (Claude Sonnet 5 does not), append a `{"role": "system"}` message instead. A changed tool definition goes in a `tool_addition` block, which needs the `inline-tools-2026-09-15` beta header and a platform that accepts it, and can still cause a cache miss.